A channel can disappear from Claude Tag because someone deleted it in Slack, an action that Claude Tag read-only mode permits. Taking the channel out of Claude Tag by hand is treated differently: the mode refuses it, except where one of the channel's settings prevents removal through the Claude Tag API (beta, Claude Enterprise organizations only). The mode also turns down an attempt to set a channel up from the administrative settings in claude.ai.